The `worker-classification` skill in Anthropic's claude-for-legal employment-legal plugin tells Claude to close with the next-steps decision tree defined under `## Outputs` in the plugin's CLAUDE.md. Claude is to customize the options to what the skill just produced. The tree has five default branches: draft the X, escalate, get more facts, watch and wait, and something else. The skill calls these a starting point, not a lock-in, and says: "The tree is the output; the lawyer picks."